**Settings > Capabilities > Credentials** lists the sites for which you can save an API key for use with Claude Science, which is in beta and needs a paid Claude plan. When a service on that list requires a key, add it in **Credentials** itself or on the card that appears under Claude's reply. Don't put the API key in your chat messages.